`replayed thinking blocks in the later request: N` decides whether a pair of Claude API requests is evidence at all. The Python script `prefix_diff.py` prints it for each consecutive pair when checking preserved thinking, the validation of replayed `thinking` blocks on models such as Claude Fable 5.2. Only a value above 0 makes the pair informative. At 0 there was no block to check, which is common for the first pair of every conversation and for harnesses that strip thinking.